**Deciding Which Optional Arguments to Set on `anthropic_beta_environment`**

The Anthropic Terraform provider uses `anthropic_beta_environment` for cloud and self-hosted environments alike. The human-readable `name` is mandatory, and everything else is a choice. These questions cover the optional arguments.

**Who should see the environment?** Set `scope` to "organization" for visibility to all accounts, or to "account" for visibility to the owning account only. In an API organization, "organization" is the only supported value and "account" is rejected. Left unset, `scope` takes a default based on the organization type.

**Will the environment be destroyed or replaced?** If not, leave `deletion_protection` alone. It defaults to `true`, which makes Terraform refuse either operation, because both delete the environment. If so, plan two steps: set the argument to `false` and apply that change, then destroy or replace.

**Are extra beta header values needed?** The value `managed-agents-2026-04-01` is always sent in the `anthropic-beta` header, along with the provider's `betas`. Use the resource's own `betas` list for anything additional. Editing only that list results in an in-place update. When the API no longer accepts a value, fix the list and run `terraform apply -refresh=false`.

**Does the environment need labels or notes?** Use `description` for a text description and `metadata` for your own key-value pairs, given as a map of strings.

**Does the environment need configuration?** The remaining optional argument, `config`, holds the environment configuration.